**Reference card: five signals in Compliance API content responses**

The content endpoints of the Claude Compliance API show absent or substituted material in several ways. Local sessions are those on users' machines, and remote sessions are those in the cloud.

| What you observe | Where | Meaning |
| --- | --- | --- |
| `deleted_at` is populated | Chat listing | A user deleted the chat in claude.ai. The chat stays listed, and its content cannot be retrieved. |
| 404 | Messages endpoint for a deleted remote session | The session's transcript is gone, and the session is also absent from listings. |
| 503 Service Unavailable | Local session transcript content | The organization's customer-managed encryption key cannot currently be used. Session metadata is still listed. |
| Placeholder `text` block or marker message | Local session transcript | The placeholder stands where binary content was omitted. The marker message stands in for the system prompt. |
| Text in place of a document | File content endpoint | claude.ai stored the chat attachment as extracted text. |

The first two rows both concern deletion and behave differently. A deleted chat leaves a visible entry, whereas a deleted remote session leaves none in the list, so code that detects deletion by reading `deleted_at` on chats cannot be reused for remote sessions.

The last row applies to some Word, PowerPoint, and PDF uploads. For those attachments the original file is not available through the Compliance API, and the extracted text is what the endpoint returns.

One omission has no row because it is simply left out: local session transcripts do not include citation metadata on `text` blocks.